Two colleagues at a nonprofit are building different things on Zoom. Luis needs user-level messaging in team channels, while Ingrid is building a bot. They want to know whether both must switch on chat in their app's settings.

Only Ingrid must. In the Zoom plugin in Anthropic's knowledge-work-plugins repository, the Team Chat setup guide says enabling Team Chat on the Features page is for the Chatbot API only. Apps using just the Team Chat API, which is user-level messaging, skip it, so Luis moves on.

Ingrid opens the **Features** page, then the **Surface** tab, and checks **Team Chat** under **Select where to use your app**. She then sets the **Home URL**, her app's home page, and the **Domain Allow List**, the URLs the Zoom client should accept. The guide's example for both is `https://yourdomain.com`.